**`redirectHost` in `bootstrapOidc`**

`redirectHost` is an enum attribute of Claude Desktop's `bootstrapOidc` object (since 1.10628.0), the key that describes the OpenID Connect provider used to sign in to an organization's bootstrap server. It accepts one of two values, `127.0.0.1` or `localhost`. Use `localhost` only if the redirect URI registered at the identity provider specifies it, as `http://localhost:<port>/callback` does.

```json
"redirectHost": "localhost"
```